**Q: My `requirements` already include `anthropic`, and my Rust sidecar already depends on the `anthropic` crate. Do I need different packages to reach Claude Models on Google Cloud (Anthropic managed)?**

The packages stay the same, but each needs an optional piece switched on. In Python, that piece is the `google_cloud` extra, which gives you the `AnthropicGoogleCloud` client:

```bash
pip install -U "anthropic[google_cloud]"
```

In Rust, it's a crate feature named `google-cloud`, which gives you `google_cloud::Client`. Add `tokio` with its `macros` and `rt-multi-thread` features too:

```bash
cargo add anthropic --features google-cloud
cargo add tokio --features macros,rt-multi-thread
```

Watch the spelling, since the Python extra has an underscore and the Cargo feature has a hyphen. Both clients for Claude Models on Google Cloud (Anthropic managed) are in beta.